A hospital-scheduling software vendor wants a defect sweep of its whole product, which is several times more code than Claude can hold at once. The approach for work larger than one context window is to split it into parts and give each part one session or one subagent.

Anthropic compared both on an internal defect-search benchmark. Claude Opus 5.5 as orchestrator, delegating to Claude Sonnet 5.5 subagents, scored about the same as one Opus 5.5 session per part at its default effort, and cost about a third less.

A stronger coordinator did not help there. With Claude Fable 5.2 orchestrating in place of Opus 5.5, cost rose 19% and the score stayed about the same. To build the delegated version, use multiagent orchestration in Claude Managed Agents and set the model for the orchestrator and each subagent.